**Worked example: sizing a call cap for a Claude agent loop**

Suppose a research agent built on the Claude API has 1,000 recorded tasks, and a few of them loop without finishing. The counts here are invented for illustration. The team wants a cap on calls per task. A cap is a stop, meaning a limit that the application's code enforces and the model never sees.

First, each candidate cap is replayed against the records to count what it would have cut off.

| Candidate cap | Tasks it would have ended | Of those, answered right |
|---|---|---|
| 12 calls | 90 | 71 |
| 25 calls | 14 | 3 |
| 40 calls | 9 | 0 |

A cap of 12 falls inside the range that healthy tasks use and discards 71 good answers. A cap of 40 sits above that range, so the team picks it. Placed there, it will rarely shift p50 or p90 latency (the median and 90th-percentile task times), and the team judges it by the worst case.

Second, the cap gets a partner. Used alone, it ends a task with no answer. A last-call message, which tells the model that its next call is its last, is the matching signal: the model can read it and wrap up, though nothing enforces it. The cap stays because a signal is only advisory.

Third, the team checks how the target model treats such a message. Some Claude models take harness text (text that the application inserts) inside or directly after a tool result for a possible prompt injection.

Last, the pair runs on the eval, the team's scored task set. A push to finish can lower quality, and every time the cap fires an answer is lost.